A supply-chain analyst learning to build agents sees a test marked as failed and has no idea what the agent did along the way. Anthropic's StockPilot workshop (Code with Claude 2026) sends her to the session transcript. With her starter agent deployed to Claude Managed Agents, she can ask it something:

```bash
uv run stockpilot --agent starter "What's the stock for SKU-0042 at WH-EAST?"
```

After she refreshes the Console, a new session is listed under her agent. Clicking into it shows the full transcript: every tool call, every Bash command the agent ran in its sandbox, and the skill files it loaded. The workshop treats this view as the debugging surface for the rest of the exercise. Its division of labor is that the eval CLI reports PASS or FAIL, while the Console shows why.